**A long input string tripped my mock's `expect:` regex, though the pattern should have matched it. Is length a factor?**

It is. In a Claude Code plugin eval suite run with `claude plugin eval`, every `/regex/` pattern in a mock's `expect:` guard checks values only up to a maximum length. A value longer than that counts as a violation, and a violation aborts the run with score 0.

How you write the pattern affects the limit. Quantifiers such as `*`, `+` and `?` can lower it, while a leading `^` raises it. So anchor the pattern with `^` and keep quantifiers few. For example, `/^Summary:/` is anchored and has no quantifiers, which makes it a better choice than `/.*Summary:.*/` when the value begins with that word.